**Where `deny_message` goes in Claude Managed Agents**

`deny_message` holds text that a client attaches when refusing a paused tool call in Claude Managed Agents. It belongs on a `user.tool_confirmation` event whose `result` is `"deny"`, and it can be left out. Its reader is the agent: the platform delivers the string as the result of the rejected tool call, which gives the agent what it needs to change its approach.

```json
{ "type": "user.tool_confirmation", "tool_use_id": "sevt_def456", "result": "deny", "deny_message": "Read .env.example instead" }
```